**Q: We don't have a written delegation of authority, so I guess whatever I tell the corporate-legal setup about approvals just stays buried in its config file?**

It doesn't have to. If you did not upload a delegation of authority, the cold-start interview skill of Anthropic's corporate-legal plugin (anthropics/claude-for-legal) tells Claude to make an offer at the end of Part 1, the company profile stage. The offer is to write your escalation and authority lines up as a standalone delegation-of-authority note that you can share and maintain. The note holds the same content Claude just captured in the interview, put into a format you can circulate.